The memory tool in the Claude API does no saving or reading on its own. In this respect it works like a tool you define yourself. Claude requests an operation with one of six commands: `create`, `view`, `str_replace`, `insert`, `delete` or `rename`. For example, `create` saves a note and `view` reads one. The developer's code performs the requested operation and then sends the result back to Claude. Adding the tool to a request therefore enables the commands, but an implementation of each command has to come from your application.